The Engineering plugin's `documentation` skill, published by Anthropic in anthropics/knowledge-work-plugins, lists what API documentation should include. An endpoint reference with request/response examples comes first. The skill then calls for authentication and error codes, for rate limits and pagination, and finally for SDK examples.